GitHub tools that worked on one network may start failing in Claude Desktop on 3P once the device joins a different one. The remedy is a full restart of the app: quit Claude Desktop, then open it again. The cause is a proxy that was resolved at server startup and retained afterward by the server behind the built-in GitHub connector.